**Q: Does choosing Aggressive, Measured or Conservative in ip-legal actually change anything downstream?**

According to the plugin's cold-start-interview skill, it does. The enforcement posture, your practice's stance toward apparent infringement, feeds two skills in the claude-for-legal ip-legal plugin: /infringe, which triages infringement, and /cd, which handles cease-and-desist letters. The interview states that "every triage and draft gets run through your posture before the skill concludes." A team that picked Conservative and a team that picked Aggressive would therefore each have their infringement triage and letter drafts checked against their own stated stance before either skill finishes.